The `aud` claim is the audience of a GitHub Actions identity token, and the workflow chooses it at the moment it requests the token. With curl, you append `&audience=https://api.anthropic.com` to `$ACTIONS_ID_TOKEN_REQUEST_URL`. With `actions/github-script`, you call `core.getIDToken('https://api.anthropic.com')` in JavaScript. For Workload Identity Federation with the Claude API, a federation rule (which decides which runs may authenticate) can check that value in its `match` object, as in this excerpt from an example rule:

```json
"match": {
  "audience": "https://api.anthropic.com"
}
```